Opening a matter, viewing all matters, choosing which is active, archiving one and detaching to practice-level work are five separate jobs in Anthropic's ai-governance-legal plugin (claude-for-legal repository). Opening includes a short intake and writes `matter.md`, and the overview reports each matter's status and active flag. One command per job:

```
/ai-governance-legal:matter-workspace new <slug>
/ai-governance-legal:matter-workspace list
/ai-governance-legal:matter-workspace switch <slug>
/ai-governance-legal:matter-workspace close <slug>
/ai-governance-legal:matter-workspace none
```

Here `<slug>` is the matter's identifier. All five belong to the matter-workspace skill, whose argument hint reads `<new | list | switch | close | none> [slug]`.